**We're replacing the S3 bucket behind an EFS workspace, and it also receives our Transcripts. What order do the Admin API calls go in?**

Register the new bucket, activate it, then send the attach request with the new bucket's ID. The attach request is the workspace update, `POST /v1/organizations/workspaces/{workspace_id}`, that sets `inference_data_privacy.safeguards_storage` to type `external`.

Since `transcripts_storage`, the field that sends Transcripts and Safety Cases to a bucket, names your old bucket, set it to the new bucket's ID in that same request.

Don't detach the old bucket first. If you do, new Sealed Safety Data can go to Anthropic-managed storage. This sequence applies to customer-owned storage in Enterprise Frontier Safeguards (EFS), which is in beta. As with any attach, the change doesn't take effect right away.